Every server pod reports ready, yet `helm upgrade` exits with a failure. The platform team at a car-sharing app sees this right after restoring Monday's database backup, and they are tempted to ignore Helm since the servers look healthy. On Wednesday, after that backup, an environment had received a new key.

This pattern has a known cause in self-hosted Claude Managed Agents on Kubernetes. Once the servers have started, a Job compares each environment's key with the database. A key created after the backup is absent from the restored database, so the Job fails even though the servers are ready.

Check whether an environment key needs replacing. The environment Job's log confirms it: if it says `Secret {namespace}/{name} records key {key}`, delete that Secret and run the server's `helm upgrade` again to get a new key. For any other error, keep the Secret.